A platform maintainer runs one approval bot for several teammates who use Claude Code. Most see long commands in their chat messages, but one teammate always gets a short fragment ending in an ellipsis.

The version on that machine is the thing to check. The bot is a Claude Code channel, an MCP server that relays permission prompts. Clients before Claude Code v2.1.211 cut `input_preview`, the display text of the tool's arguments, to 200 UTF-16 units with a trailing ellipsis, and they relay `description`, the summary of the call, raw. Clients on v2.1.211 or later sanitize both fields and relay text whole up to 3,500 code points. The bot should treat both fields as untrusted unless the maintainer controls the client fleet.

Channels are in research preview, and Team and Enterprise organizations must enable them explicitly.